**An error that asks for a token, fixed by dropping `resumption`**

One 400 error in Claude's Resumable Messages beta can mislead by its name. It occurs when a retry holds a fallback credit token but no resumption token. The remedy here is to take `resumption` off the retry, since the request that produced the fallback credit token didn't use Resumable Messages and its retry shouldn't either. The code on this `invalid_request_error` is `resumption_token_required`, the same one used when a resumption token is missing for other reasons.